**My last search still finds `sk-ant-`. Did I fail the migration check?**

*First time doing this. I repeated the search at the end of the Claude Managed Agents migration for our `limited` cloud sandbox, expected nothing, and got a match.*

Not necessarily. The final check confirms two things: no sandbox code makes a call from your list of calls to move, and no other organization's API key remains. It doesn't certify that the sandbox holds no Claude keys. The migration steps leave in place keys owned by the organization that runs the session and by its trusted organizations, so a passing check can coexist with your match. If the key is one of those, it belongs to a separate follow-up job: move its remaining calls out and remove it, even from a vault. Managed Agents is in beta.